`No ingress rules were defined` is a log message from cloudflared, the component that connects outbound to the tunnel edge in an MCP tunnel on Claude Platform (research preview). It means cloudflared has no local target, and the caller sees HTTP 500. Two additions to the cloudflared service fix it. One is this flag:

```
--url http://localhost:8080
```

The other is this setting:

```yaml
network_mode: "service:mcp-proxy"
```